For one of Claude Code's two MCP filter lists, an empty array and a missing key mean the same thing: no server gets blocked. Blocking starts once the list has entries, and it covers the servers those entries match. The allowlist, `allowedMcpServers`, differs here, since `[]` there allows no servers apart from those that skip its check. The list where empty equals unset is the denylist, `deniedMcpServers`.